**Step 9 of Intake & Assessment: completion summary**

Step 9 closes Subskill 1, Intake & Assessment, in the Prior Authorization Review skill from anthropics/healthcare. The skill tells Claude to show a concise completion summary covering the request ID, the member, the service, the coverage policy match, the criteria met, overall confidence, the recommendation and the files created. Claude then asks whether to proceed to Subskill 2 (Y/N). Answering Y returns to the orchestrator to run Subskill 2, while N saves state and exits.